**`update()` with a new `path`**

Calling `client.beta.memory_stores.memories.update()` in the Python SDK with a different `path` renames or moves a memory inside a Claude Managed Agents memory store (beta). The memory is selected by its ID, and the new location is given as a keyword argument. With `mem` as the memory and `store` as its store:

```python
client.beta.memory_stores.memories.update(
    mem.id,
    memory_store_id=store.id,
    path="/archive/2026_q1_formatting.md",
)
```

The same method accepts `content`, so a single request can alter the location, the text, or the two together.